Jonas, a backend developer on a Team organization's plan, has used Claude Code without add-ons and is about to load his first personal one. He is curious whether that changes how file writes, processes and tool calls are handled.

It does. Plugins a person installs sit in the `user` tier, and the `sec-default` mod built into Claude Code exists to keep organizational policy out of that tier's reach. Its built-in copy has hooks on `tool.call`, `tool.run`, `agent.call`, `prompt.submit`, `fs.write`, `fs.stat`, `fs.list`, `process.run` and `process.spawn`, and these read as absent until a `user`-tier module loads.

So before Jonas loads a plugin with a hooks module, those nine hooks of that copy count as not there. From the moment a `user`-tier module loads, each of those events runs its chain, the ordered sequence of hooks that plugins have placed on it.